A curator's assistant at a museum shows a yes/no prompt for the app's own "move artifact record" tool. When a call to an MCP server pauses for permission, nothing appears and the run sits waiting.

In Claude Managed Agents, one event answers every call that needs approval: `user.tool_confirmation`. The TypeScript reference custom tool loop (`@anthropic-ai/sdk` 1.19.0 or later, beta namespace) sends it whenever a call's state is `ask`, whether the call is custom (`agent.custom_tool_use`), built-in (`agent.tool_use`) or MCP (`agent.mcp_tool_use`):

```typescript
const approved = await approvedByUser(call.name, call.input, signal);
await client.beta.sessions.events.send(session.id, {
  events: [{
    type: "user.tool_confirmation",
    tool_use_id: call.id,
    result: approved ? "allow" : "deny"
  }]
}, { signal });
```

`approvedByUser` is the developer's own prompt function, `call` is the tool-call event, and `signal` is an `AbortSignal`. The field is `tool_use_id` for all three kinds, set to the call event's `id`. When nobody is watching a run, answer `deny`.